**Finding and resuming sessions in VS Code with Claude Code 2.1.33**

Searching for a session by its branch name works in Claude Code's VS Code session picker as of version 2.1.33, which also put git branch and message count in the picker. Users signed in with OAuth got a further option in that version: browsing sessions from claude.ai and resuming them in VS Code. The changelog calls this feature remote sessions.